**Is one API call too limited for real features?**

*I assumed a single call to Claude means sending just the user's text, so anything involving our help articles needs a multi-step pipeline. Right?*

No, one call can hold more than that. A single request means one Messages API request with one answer coming back, and it isn't restricted to the raw input. For a support feature, the request can include the ticket, the help articles that your code looked up for that ticket, and a few earlier replies you liked, which Claude can follow as examples.

Your code does the lookup before sending, so this still counts as a single request. Built with reference material and examples like these, a single request is usually enough for many features.